# Design note: which Anthropic TypeScript SDK call serves each job

A service has three jobs: send prompts kept on a local Model Context Protocol (MCP) server, let Claude run that server's tools, and submit groups of standard Messages requests. In the code, `anthropic` is an `Anthropic` client and `mcpClient` is a connected MCP client.

**MCP access.** The Claude API's `mcp_servers` parameter connects Claude directly to remote servers, and it suits URL-accessible servers when tools are the only need. This server is local and its prompts are required, so the design uses the SDK's helpers from `@anthropic-ai/sdk/helpers/beta/mcp`.

**Prompts.** The output of `getPrompt` passes through `mcpMessages` into `anthropic.beta.messages.create()`.

```typescript
const { messages } = await mcpClient.getPrompt({ name: "my-prompt" });
await anthropic.beta.messages.create({
  model: "claude-opus-5-6",
  max_tokens: 1024,
  messages: mcpMessages(messages)
});
```

**Tools.** The output of `listTools` passes through `mcpTools` into the beta tool runner.

```typescript
const { tools } = await mcpClient.listTools();
await anthropic.beta.messages.toolRunner({
  model: "claude-opus-5-6",
  max_tokens: 1024,
  messages: [{ role: "user", content: "Use the available tools" }],
  tools: mcpTools(tools, mcpClient)
});
```

**Grouped requests.** Batch processing lives in the `messages.batches` namespace. Every item in `requests` pairs a `custom_id` with `params`, which match a standard Messages API request exactly.

```typescript
const batch = await anthropic.messages.batches.create({
  requests: [
    {
      custom_id: "my-first-request",
      params: {
        model: "claude-opus-5-6",
        max_tokens: 1024,
        messages: [{ role: "user", content: "Hello, world" }]
      }
    }
  ]
});
```

Results become available when the batch's `processing_status` is `'ended'`. The service then awaits `anthropic.messages.batches.results(batch.id)`, walks the entries with `for await`, and reads `entry.result.message.content` for those whose `entry.result.type` is `"succeeded"`.